AIG is using Claude inside its underwriting, according to Anthropic's guide "Claude for the financial industry." The guide reports two results. Review timelines were compressed by more than 5x in early rollouts, and data accuracy went from 75% to over 90%. The timeline figure is tied to those early rollouts, as the guide states it.